**Should I keep the setup token once my MCP tunnel is running?**

Our Claude Enterprise MCP tunnel is up. I figured I'd leave the setup token active, since we might want it someday. We installed with Docker Compose, if that matters.

**Answer:** Revoke it now that setup is finished. The advice is the same for installs on Docker Compose and on Helm, and each has its own revocation steps.

A tunnel has two kinds of token: the setup token and the connect token, which authenticates the tunnel client's outbound connection. An attacker holding both can add their own certificate authority (CA) to the tunnel, run a proxy that Anthropic trusts, and read your requests, OAuth tokens included. A setup token left active is half of that pair.